**Questions and answers on Wiley Scholar Gateway in the Claude marketplace**

*Does the Claude marketplace list a plugin from Wiley for scholarly material?*
Yes. The entry is titled Wiley Scholar Gateway, and according to its listing it is meant for accessing academic research and publications.

*Who is credited with the server behind the plugin?*
Wiley is. The marketplace description calls it the "Scholar Gateway MCP server by Wiley".

*What kind of software does the listing say it is?*
It is described as an MCP server. The abbreviation MCP refers to the Model Context Protocol, through which an AI application connects to external tools and data that a server provides.

*What content does the description name?*
Two things are named: academic research and publications. The complete wording is "Scholar Gateway MCP server by Wiley for accessing academic research and publications".

*Where is the listing, and what link does it offer?*
The Wiley Scholar Gateway page is on claude.com among the marketplace plugins, at https://claude.com/marketplace/plugins/wiley-scholar-gateway. A link labeled "Add to Claude" appears on that page and opens in a new tab.